**Q: How is Claude supposed to separate what my site says from what it merely suggests when running smb-onboard?**

The rule in the smb-onboard skill's website-research reference, part of Anthropic's Small Business plugin, is not to infer anything the site doesn't actually say. Guesses and facts are to be kept apart in what Claude shows back to the owner, and anything inferred rather than read should be labeled as such. The reference illustrates the line with a pair of examples. Judging that a business "looks premium" from a photo is a guess. The words "prices start at USD 200" printed on a pricing page are a fact.